Which credential should an application send to Claude in Microsoft Foundry? Two kinds are supported: a key copied from the Foundry portal, or an access token sent in the `Authorization: Bearer {TOKEN}` header. The model can settle the question, because Claude Mythos models call for the token. The first method is API key authentication, and the second is Microsoft Entra ID authentication.